**Two engineers talk through a paused fallback response**

Priya and Tom maintain a Claude API service that uses server-side fallback (the request's `fallbacks` field), message threads and the Resumable Messages beta.

**Tom:** The first model refused in the middle of a tool call, and the fallback model answered. I didn't expect that.

**Priya:** With Resumable Messages enabled, a refusal inside a tool call is able to fall back. Whatever blocks the refusing model completed are still in `content`. The unfinished block isn't, so we take it off the screen.

**Tom:** I was working from the general "Refusals and fallback" guidance.

**Priya:** For our requests, the Resumable Messages refusal rules apply whenever there is a `refusal` stop or server-side fallback is in use, and they override the general guidance wherever the two disagree.

**Tom:** Now the fallback model's response has paused. Should I set `model` to the fallback model when I resume?

**Priya:** No. Send the same `model` and `fallbacks` as before. The model that paused picks the turn up again, and that includes the fallback model.

**Tom:** Can I lean on the thread for history?

**Priya:** Not here. A message thread doesn't store a response from the fallback model, so the resume needs that response's token plus the full conversation.

**Tom:** And if the resuming request gets refused, does it fall back again?

**Priya:** A resuming request doesn't fall back, even with `fallbacks` still set. We start the turn again. The exception is a turn that paused at `pause_turn`, where a retry on another model might be possible.